A law firm's IT manager, Tomás, wants only the research team to have conversations that can go on to run code and build files. His plan is to leave the firm-wide switch off and enable the feature on a single custom role.

That plan won't work on a Claude Enterprise plan. The feature is Chat and Cowork unified, the admin name for the new unified Claude experience, where a chat continues in a cloud sandbox when a task needs agentic work. A role grant takes effect only if the organization setting, in Organization settings > Capabilities, is also on.

Turning it on has a side effect Tomás must plan for: every member holding the User, Admin, Owner or Primary Owner role gets access. Members on custom roles get it only when their role includes Chat and Cowork unified.